At the top of a volunteer's PHP script, which drafts match reports for an amateur football league, sits a secret key pasted in as a string. She deletes it by hand before every commit and has nearly forgotten twice.

The Anthropic PHP SDK can find credentials without any key in the code. Constructing `Anthropic\Client` with no arguments resolves them from the environment:

```php
use Anthropic\Client;

$client = new Client();
```

Three things can supply the credential: the `ANTHROPIC_API_KEY` environment variable, the `ANTHROPIC_AUTH_TOKEN` environment variable, or a profile created with the Anthropic CLI command `ant auth login`. This form is the preferred one for local development, and a key should not be hardcoded. The volunteer sets a variable or logs in with the CLI, removes the string, and uses the same `$client` for her Claude Managed Agents calls.